To show what an interactive Claude Code slash command looks like in actual use, Anthropic's plugin-dev plugin borrows a command from another plugin. The borrowed command allows the AskUserQuestion tool, which gathers choices from the user, along with Read, Write and Bash, through the frontmatter line `allowed-tools: AskUserQuestion, Read, Write, Bash`. Its other frontmatter line is `description: Launch multi-agent swarm`. The example appears in plugin-dev's command-development skill in the anthropics/claude-plugins-official repository on GitHub, and the plugin it comes from is multi-agent-swarm.